**Q: I assumed the subagent that a listener calls in the email-agent demo (claude-agent-sdk-demos) runs on Opus unless I say otherwise. Right?**

No, the default is haiku, chosen for speed. In Anthropic's email-agent demo, a TypeScript listener calls a subagent with `context.callAgent`, which takes a `SubagentOptions` object. That object has an optional `model` field that accepts exactly three values: `"opus"`, `"sonnet"` or `"haiku"`. If you omit the field, the call uses haiku. To get Opus, set `model` explicitly alongside the prompt and the JSON Schema for the structured response:

```typescript
const result = await context.callAgent<{ summary: string }>({
  prompt: `Summarize this email: ${email.body}`,
  schema: {
    type: "object",
    properties: { summary: { type: "string" } },
    required: ["summary"]
  },
  model: "opus"
});
```